**Q: We rely on a couple of beta features in the Claude API. If we move to Claude Platform on AWS, is there a special AWS way to opt in?**

No special mechanism exists. Send the standard `anthropic-beta` header, exactly as you do with the first-party Claude API.

This works because Anthropic runs both platforms and Claude Platform on AWS uses the Claude API endpoints directly. Most new features and beta headers become available there without a separate integration step, and the overall result is feature parity with the first-party Claude API. The parity has exceptions: Claude Platform on AWS has documented feature limitations, so check the betas you depend on against that list before you migrate.